**Does the initiating-coverage balance sheet only show net PP&E? I assumed the gross figure was skipped.**

No, the gross figure is there. The non-current assets block in the balance sheet template of the initiating-coverage skill (equity-research plugin, anthropics/financial-services repository) shows property, plant and equipment in three rows: gross PP&E, accumulated depreciation and net PP&E. Accumulated depreciation appears in parentheses as a negative. Intangible assets, goodwill and other non-current assets come next, then a non-current total, then Total Assets. With the year columns cut to one, the rows read:

```
Non-Current Assets:
  PP&E, gross           XX
  Accumulated Depr.     (XX)
  PP&E, net             XX
  Intangible assets     XX
  Goodwill              XX
  Other non-current     XX
Total Non-Current       XX

TOTAL ASSETS            XX
```